`audioOption.connect` is set to `false` at join time in the Zoom plugin's session join pattern for the Zoom Video SDK on Windows. Two companion fields on the `ZoomVideoSDKSessionContext` make the user join muted with local video off:

```cpp
context.audioOption.connect = false;
context.audioOption.mute = true;
context.videoOption.localVideoOn = false;
```

Media starts later, once the delegate's `onSessionJoin()` callback fires. There the code connects audio by calling `startAudio()` on the helper from `getAudioHelper()`, and starts video by calling `startVideo()` on the helper from `getVideoHelper()`.